**Incident Write-Up: The Status Indicator That Never Changed**

*System.* A TypeScript chat front end drives a Claude Managed Agents session (beta). Two helpers of its own wrap the API: `sendMessage` posts a `user.message` to `POST /v1/sessions/{id}/events`, and `openStream` opens the Server-Sent Events (SSE) connection at `GET /v1/sessions/{id}/events/stream`.

*Symptom.* On some turns the indicator stayed on its idle state, because the client never saw `session.status_running`.

*Cause.* The handler sent the message and only then connected:

```ts
await sendMessage(sessionId, text);
const stream = await openStream(sessionId);
```

A session's event stream delivers only events that occur after it opens. It does not replay current state or earlier events. Whenever the session changed status between the two calls, that fast transition was emitted before anyone was listening, and it never arrived on the stream.

*Fix.* The calls were swapped to the stream-first order, so the connection exists before the message triggers any activity:

```ts
const stream = await openStream(sessionId);  // opens SSE connection
await sendMessage(sessionId, text);
```

*How the missing events were confirmed.* The team called `GET /v1/sessions/{id}/events`, the paginated list that holds a session's full history, and found the status events there. Listing is the way to read anything emitted before a stream opened.

*Follow-up.* The page that reopens an existing conversation had also relied on the stream alone. It now loads past events from the list and uses the stream only for live events from the point of connection onward.